**Why Claude Code may exit at startup when managed settings can't be read**

An immediate exit at launch could result from the administrator's managed settings being unreadable. From Claude Code 2.1.247 (August 26, 2026), the existence of per-user Windows registry settings or of settings supplied by the host did not prevent that exit. The behavior was part of organization sign-in enforcement.